"Test the limit" asks the builder of a non-promptable Claude Platform offering to try to break the restriction that the product enforces on end customers. The first attempt comes before launch. Further rounds follow any change to the model, the prompt or a feature. A record of the results should be kept.